A deal's next step can go stale in two ways. It may still say "send pricing" after an email shows that the pricing went out, or it may be empty although a recent meeting explicitly set a next action. In either case Claude is to propose a replacement value, or an empty field for a completed step, displayed as current → proposed. The HubSpot field involved is `hs_next_step`, and the rule is the next-step check of the `crm-autopilot` cleanup checklist in Anthropic's small-business plugin.